**Starting and watching a dream without the CLI**

To consolidate Claude Managed Agents session transcripts from the browser, you need the session IDs joined by commas. In Anthropic's Code with Claude 2026 workshop "Agents that remember — Memory stores and Dreaming," a shell command produces the list. Anyone who created their later sessions in the Console can print only the three seeded historical ones:

```bash
echo "$HIST1,$HIST2,$HIST3"
```

The longer form appends `$SES_C,$SES_D`, two sessions made through the CLI. Paste the result after pressing **Dream**, then follow the job's progress live. Both steps happen on the Console's Dreams page, `https://platform.claude.com/workspaces/<workspace>/dreams`.